**Where do the system prompts live in the knowledge-wiki quickstart, and what does each file cover?**

They are in the `prompts/` folder of the knowledge-wiki quickstart in anthropics/claude-quickstarts. Two files, `analyzer_system.md` and `organizer_system.md`, hold the consolidation method, the stage where analyzers check what was filed against the documents and an organizer tidies the wiki. Each of those two ends in an instructions block that the notebook fills in when it creates the agents. The lead agent's prompt is `lead_system.md`, which carries the run's standing rules and the shape of the report. The baseline analyst's prompt is `baseline_system.md`.